EULER is a plugin listed in the Claude marketplace, at claude.com/marketplace/plugins/euler. It lets users do two things from within Claude: manage their partner program and access their Partner Data Lake. The listing puts it as "Manage your partner program and access your Partner Data Lake with Claude." The page also carries an "Add to Claude" link and a list of the tools that the plugin provides.